Seating-chart agents at a wedding-planning service run on workers that the team operates itself, using a credential made by hand almost a year ago. The developer needs a fresh one without setting up a new environment.

`cma-server-admin mint-key`, part of the admin CLI in the self-hosted Claude Managed Agents release archive, creates a new environment key for the same environment:

```bash
echo "$ANTHROPIC_API_KEY" | ./cma-server-admin mint-key \
  -base-url http://127.0.0.1:8400 -env env_01595EKxaaTTGwwY3kyXdtbs -key-file -
```

Here `ANTHROPIC_API_KEY` holds the server API key, `-env` takes the environment's ID, and the local address requires a running port-forward. The command prints the new key, and it writes the key's ID and expiry to standard error.

Minting doesn't update the workers. For each process that polls, set the new key as `ANTHROPIC_ENVIRONMENT_KEY` and restart the process. Revoking the old key comes after that.